**Q: TypeScript, Claude Agent SDK. Which imports and what boilerplate for one custom tool?**

Bring in `tool` and `createSdkMcpServer` from `"@anthropic-ai/claude-agent-sdk"`, plus `z` from `"zod"` for the input schema. Call `tool()` with a name, a description, the Zod fields and an async handler, then wrap the result in an in-process MCP server.

```typescript
import { tool, createSdkMcpServer } from "@anthropic-ai/claude-agent-sdk";
import { z } from "zod";

const getTemperature = tool(
  "get_temperature",
  "Get the current temperature at a location",
  {
    latitude: z.number().describe("Latitude coordinate"),
    longitude: z.number().describe("Longitude coordinate")
  },
  async (args) => ({ content: [{ type: "text", text: "..." }] })
);

const weatherServer = createSdkMcpServer({
  name: "weather",
  version: "1.0.0",
  tools: [getTemperature]
});
```

Swap the `"..."` placeholder for the text Claude should see as the tool result. To make the tool callable, hand `weatherServer` to the `mcpServers` option of `query()`.